**All I have saved from last night's Claude Managed Agents run is the `session` object. What's the Python for printing the grader's verdict?**

Retrieve the session again to get its current state, then loop over `outcome_evaluations`. With the Python SDK:

```python
session = client.beta.sessions.retrieve(session.id)
for ev in session.outcome_evaluations:
    print(f"{ev.outcome_id}: {ev.result}")  # outc_01a...: satisfied
```

Each printed line pairs an outcome's ID with its result, such as `outc_01a...: satisfied`. An outcome is the rubric-graded goal that you sent as a `user.define_outcome` event, and `satisfied` means it is finished. Managed Agents is in beta, but the SDK sets the `managed-agents-2026-04-01` header automatically on all `client.beta.sessions.*` calls, so this retrieve call needs no extra header from you.